**The context-limit error in Claude Code**

The context-limit error is the message that Claude Code shows when a conversation hits its context limit. Version 2.1.235, released on August 18, 2026, improved its wording. The error began to say when auto-compact, the automatic form of compaction, is turned off, and to point to `/config` as the place to re-enable it.